Four behaviors in the Model Context Protocol (MCP) are intentional under the project's trust model and do not count as vulnerabilities: LLM-driven tool invocation, server side effects, stdio command execution, and denial of service by a stdio peer. Anyone preparing a private advisory should check a finding against these first, then confirm what remains in scope and what a report should include. All of this is set out in the MCP project's `SECURITY.md`.